An insurance software company wants one agent to check six hundred claim documents. Its engineers have been splitting the pile by hand, opening many sessions, and pasting the answers together afterward. The company already runs self-hosted Claude Managed Agents, which has a feature suited to this job: dynamic workflows, currently in beta.

With dynamic workflows, the agent handles a large task by writing a script. The script starts many agents and combines their results. For a document review, the agent might write a script that starts one agent for each document. The self-hosted server executes that script in the background, and each execution is called a workflow run. The agent writes both the splitting and the merging itself, so the team can retire its manual batching.